Step 6d of the math-olympiad skill is marked "not optional." After any ABSTAIN at the verify stage, the skill automatically launches one deep-mode agent before writing the abstention into the output. That agent receives the problem statement, the best partial proof from the tight-budget solvers, the verifier gap descriptions of what did not close, and an instruction forbidding web access while allowing bounded local computation. Only if the deep agent also abstains does the skill write the abstention.